# Troubleshooting scripts bundled in an Agent Skill

These entries cover scripts stored in the `scripts/` directory of an Agent Skill and run by an agent.

## The script starts and never finishes

**Cause:** The script is waiting for someone to type. Agents work in non-interactive shells and cannot answer a TTY prompt, a password dialog or a confirmation menu, so the wait lasts indefinitely. Staying free of prompts is a hard requirement of the agent execution environment.

**Fix:** Take every input from command-line flags, environment variables or stdin. If a required value is absent, report it with guidance:

```
$ python scripts/deploy.py
Error: --env is required. Options: development, staging, production.
Usage: python scripts/deploy.py --env staging --tag v1.2.3
```

## A Ruby script has trouble with its gems

**Setup:** The script declares gems with `bundler/inline`, part of Bundler, which has come with Ruby since 2.6. It is run with `ruby scripts/extract.rb` and begins:

```ruby
require 'bundler/inline'

gemfile do
  source 'https://rubygems.org'
  gem 'nokogiri'
end
```

**Check:** Look for an existing `Gemfile` in the working directory or a `BUNDLE_GEMFILE` env var, since either can interfere. Also pin versions explicitly, because no lockfile does it for you: change the line to `gem 'nokogiri', '~> 1.16'`.

## The agent misses part of a long result

**Cause:** Many agent harnesses automatically truncate tool output past a threshold, for example 10-30K characters, and critical information may be lost.

**Fix:** Return a summary or a reasonably limited amount by default, and add flags like `--offset` so that the agent can ask for more.